**Q: I skipped one of my quarterly estimated tax payments. If I use the tax-season-organizer skill, it'll just spread that amount over the quarters I have left, right?**

No. The tax-season-organizer skill, part of Anthropic's small-business plugin in the GitHub repository anthropics/knowledge-work-plugins, tells Claude never to fold a missed quarterly estimated tax payment silently into the remaining quarters. Claude is instructed to say out loud that the quarter was missed. The skill's reasoning is about timing: a late payment accrues interest and penalty from its own due date, not from the next one. A missed payment therefore stays its own item, and the division across remaining quarters covers only the quarters still ahead.